# Why a Claude Code background session can't edit a shared checkout

An edit that a Claude Code background session makes to a shared checkout is rejected until the session has moved into a worktree. From June 8, 2026 (version 2.1.169), background sessions were informed of this rule up front, and launch flags such as `--remote-control`, `--bare`, `--chrome` and `--ide` survived when a session was retired and later woken. The step that lifts the editing block is `EnterWorktree`.